**Allowing or blocking claude.ai-hosted marketplaces in Claude Code**

From Claude Code v2.1.273, an administrator can decide whether plugin marketplaces hosted on claude.ai are usable. Allowing them covers two kinds: those belonging to the organization and the claude.ai default marketplaces. Two kinds stay excluded from the allowlist even then, namely a marketplace built from a member's personal claude.ai uploads and any marketplace for which claude.ai gave no scope. Since these marketplaces are identified by host, the tool is a `hostPattern` regular expression matching `claude.ai`, such as `{ "source": "hostPattern", "hostPattern": "^claude\\.ai$" }`, added to the managed `strictKnownMarketplaces` allowlist or the `blockedMarketplaces` blocklist.